A Java backend for a karaoke-venue booking assistant spins up a workspace per franchise, and its developer wants each to start out linked to the company's Amazon S3 bucket.

The Admin API's Create Workspace request accepts the same settings as an attach request for customer-owned storage in Enterprise Frontier Safeguards (EFS, in beta). They're `inference_data_privacy`, spelled `inferenceDataPrivacy` in Java and PHP and `InferenceDataPrivacy` in C# and Go. Set `safeguards_storage` to type `external` with your `external_storage_id`, and `human_review` to type `disabled`. The new workspace uses EFS even if the organization has Legacy Zero Data Retention. The attach still doesn't take effect right away, so send only test requests with no sensitive data until it's confirmed. If the response is `workspace_created_incomplete`, the workspace exists; don't send the request again.